Dana, a budget analyst at a state transportation agency, found Claude Desktop on her work laptop one Monday and assumed she had to register somewhere first. She spent ten minutes looking for a sign-up form and wondering which password to invent.

She did not need one. When Claude Desktop is connected to Claude for Government, the agency sets up the app and each person signs in with the work account they already have. No separate Claude account is needed. Dana opens Claude and selects Sign in with your organization. In the browser that opens, she enters her work email and then signs in the way she always does at her agency.